Anthropic can lose access to your Claude Enterprise Frontier Safeguards (EFS) S3 bucket through two Terraform mistakes that replace or delete its roles. One is forcing through a different `organization_id` or `user_profile_id` after "Test setup" has passed. The other is applying the file where an older setup lives, recognizable by role names like `anthropic-efs-ingest` that are missing 20 extra characters; don't touch those roles, and contact Anthropic. The 20 characters are a bucket-specific digest, the start of the SHA-256 hash of the external ID, a slash and the bucket name. The `role_digest` line that computes them must stay as written.